**Operations note: how far a key or bucket failure reaches in Enterprise Frontier Safeguards**

On-call engineers at a platform that runs Enterprise Frontier Safeguards (EFS) for several customers need to know, before an incident, which customers depend on which storage. The answer follows from who holds each bucket and each key.

Consider a platform with three customers. Traffic from Alder and Birch uses the platform's own bucket and key. Cedar holds its own bucket, an arrangement that EFS allows in either Amazon S3 or Google Cloud Storage. Cedar also chose to hold its own key, although a customer-held key is optional. The platform sends Cedar's traffic through a workspace linked to Cedar alone, with Cedar's bucket and key attached, and Cedar's team reviews Cedar's Safety Cases.

| What fails | Who is affected |
|---|---|
| The platform's bucket or key | Every customer whose traffic uses it, here Alder and Birch |
| Cedar's bucket or key | Usually Cedar only |

The word "usually" in the second row belongs in the runbook, because confinement to one customer is the typical outcome and not a guarantee.

One variation changes the map. Had Cedar supplied a bucket but no key of its own, and had its traffic used the platform's key, a failure of that key would reach Cedar along with Alder and Birch.

Revocation belongs in the same record. The holder of a key can revoke it for the traffic that uses that key. Cedar can therefore revoke its key for Cedar's traffic, and the platform can revoke its own key for the traffic that relies on it. For each customer, the runbook should list the bucket holder and the key holder separately.